**Q: A couple of people in our Claude pilot have started packaging their own workflows as skills without being asked. I take it that's a good sign?**

It is. Anthropic's Claude adoption roadmap for financial firms calls it a strong signal that a pilot is working when champions, the members of the pilot teams, start to build their own skills. Its illustrative example shows what a skill holds: a credit analyst takes the memo workflow she has been running by hand and turns it into a skill with the firm's template, credit policy and approval flow embedded. The rest of the organization can begin using that skill immediately.